**Budgeting $15–25 per pull request review**

An average of $15–25 is the figure to plan around for each automated review that Claude runs on a GitHub pull request. Three things move the amount: how large the pull request is, how complex the codebase is, and the number of issues that need to be verified. Billing follows token usage. These prices describe Code Review for Claude Code, a feature of the Team and Enterprise plans.